**In an Agent Skill, how do I signal whether Claude should execute a bundled script or read its code?**

State the intent in the wording of the instruction. These two lines mention the same file and ask for different things:

```markdown
Run `analyze_form.py` to extract fields
```

```markdown
See `analyze_form.py` for the extraction algorithm
```

"Run" tells Claude to execute the script, while "See" tells it to read the file as reference. Execution is the most common case and is preferred for most utility scripts, being more reliable and efficient. Reading suits complex logic. Make the choice explicit for every script that your Skill's instructions mention.